A ski trip planner needs snow reports, and each resort publishes them in one corner of a large site. Hoping to keep the agent in that corner, the developer drafts this fetch list for an agent on Claude Managed Agents:

```json
"allowed_domains": ["example.com/snow-report"]
```

That entry is not allowed. On a Managed Agents agent toolset, a domain listed for `web_fetch` cannot include a path, and `/snow-report` is a path. The entry has to name the host alone:

```json
"allowed_domains": ["example.com"]
```

With this list on the toolset's `web_fetch` entry, the tool can reach only the listed host. The no-path rule for `web_fetch` is one of the ways Managed Agents differs from the Messages API, so lists written for Messages API requests deserve a check. On Managed Agents, web domain restrictions are in Beta and require the `managed-agents-2026-04-01` header.